**I opened a PR from a Claude Desktop session. I remember a CI button on a status bar, but I can't find it now. Where do I check the build?**

The **CI** button belongs to the earlier layout of the Code tab, where you click it on the status bar once the session has a pull request. Otherwise, look at the session details panel beside the chat. Your pull request is listed in the **Changes** card there, along with the status of its CI checks.

The **⋯** menu next to the PR's title holds two options: **Auto-fix**, which has Claude repair failing checks, and **Merge when ready**, which has GitHub merge the pull request. PR monitoring needs the GitHub CLI (`gh`) installed and authenticated on your machine.